`usage.prompt_tokens`, `usage.completion_tokens` and `usage.total_tokens` are the token counts that Anthropic's OpenAI SDK compatibility layer fully supports when an OpenAI SDK client calls the Claude API. Their two companion fields, `usage.prompt_tokens_details` and `usage.completion_tokens_details`, are always empty. The Python example below prints the three supported counts:

```python
import os

from openai import OpenAI

client = OpenAI(
    api_key=os.environ.get("ANTHROPIC_API_KEY"),
    base_url="https://api.anthropic.com/v1/",
)

response = client.chat.completions.create(
    model="claude-opus-5-6",
    messages=[{"role": "user", "content": "Who are you?"}],
)

print(response.usage.prompt_tokens)
print(response.usage.completion_tokens)
print(response.usage.total_tokens)
```